**What `excludeDynamicSections` relocates**

`excludeDynamicSections` in the Claude Agent SDK for TypeScript moves some content out of the system prompt and into the first user message. Version 0.2.119 changed its handling of auto-memory: the static auto-memory instructions stay in the cacheable system-prompt block. Only the per-user memory directory path and the per-machine environment values are relocated to the first user message.